**Stopping a tool loop after a time limit (Anthropic TypeScript SDK)**

Suppose a tool-calling loop should give up after five seconds, and both the requests to the API and the tools that are running should hear about it. One `AbortSignal` covers both. The beta tool runner accepts `{ signal: controller.signal }` as a second argument, separate from the message params, and forwards the signal to API calls and, through `BetaToolRunContext`, to tool `run` methods. This is the cancellation support of `BetaToolRunner`. In the code, `longTaskTool` stands for any runnable tool.

```ts
const controller = new AbortController();

const runner = anthropic.beta.messages.toolRunner(
  {
    model: 'claude-sonnet-5-6',
    max_tokens: 1000,
    messages: [{ role: 'user', content: 'Do a long task' }],
    tools: [longTaskTool],
  },
  { signal: controller.signal },
);

setTimeout(() => controller.abort(), 5000);

const finalMessage = await runner;
```